Four fresh values are needed whenever a user clicks your sign-in button and your Python back end pushes an authorization request to `auth.claude.com` for the Sign in with Claude beta. Three are random strings from the standard `secrets` module: `state = secrets.token_urlsafe(32)`, `nonce = secrets.token_urlsafe(32)` and the longer `code_verifier = secrets.token_urlsafe(64)`. The fourth is computed from the verifier and sent with `code_challenge_method` set to "S256":

```python
code_challenge = create_s256_code_challenge(code_verifier)
```

That function ships with authlib, in the module `authlib.oauth2.rfc7636`.